**When a shared setup outgrows copy and paste**

Kwame, a platform engineer, has written three sets of instructions, a delegated reviewer and two automated checks for Claude Code. Forty developers want them, and each improvement means another chat message asking everyone to recopy the files.

This is the point at which a Claude Code plugin beats standalone pieces. Skills, subagents, hooks and MCP servers work separately, but a plugin packages several of them as a single unit. Making one suits Kwame for three reasons: he can share his own setup, install it in many projects, and publish versioned releases. The developers are on the installing side. They get a setup that someone else built with one command, and updates come from its marketplace, the catalog that lists the plugin and where to fetch it.